**A colleague told me the two Zoom entitlement scopes list exactly the same endpoints. Is that correct?**

Your colleague is right. The Zoom classic OAuth scopes `marketplace_entitlement:read` and `marketplace_entitlement:read:admin` are both described as "View entitlements" in the Zoom plugin's scope reference in anthropics/knowledge-work-plugins. Each covers the same two APIs: Get app user entitlements and Get a user's entitlements. Neither scope has an API that the other lacks, so adding the `:admin` suffix does not lengthen the list in this case. Both scopes belong to the Marketplace category of Zoom's classic scopes.